The next-steps decision tree in the memo from `/ip-legal:invention-intake` (ip-legal plugin, Anthropic's claude-for-legal repository) lists five options, each with a draft Claude offers to write. First, commission the prior-art search, with a request giving claim concepts, inventors, technology classification and known references. Second, go back to the inventor for more facts. Third, route to outside counsel for § 101 eligibility or patent-vs-trade-secret judgment. Fourth, decline, send the standard inventor thank-you and archive the disclosure with the reason. Fifth, flag for trade secret instead, with a note to whoever owns trade-secret classification.